# Troubleshooting gateway connections after Claude Desktop v6.28899.2

These entries apply to Claude Desktop v6.28899.2 (2026-11-19) on Gateway connections.

**A Code turn waits, then ends.** This release made a breaking change: `inferenceGatewayAutoModeServerChecks` became on when unset. Auto mode's safety check moved to the gateway's provider, and requests began to carry session details. When no result came back, Code gave someone five minutes to pick Continue and then ended the turn.

**The turn fails outright.** A gateway that refused these requests with a 401 or 404 caused the turn to fail. Administrators who wanted the earlier behavior could set `inferenceGatewayAutoModeServerChecks` to `false`. That value took hold after users relaunched, and it preserved the built-in check only until Claude Code drops that check.

**A Claude apps gateway won't start.** Two causes came with this release:

1. `inferenceGatewayAutoModeServerChecks` had been added to `gateway.yaml`. A Claude apps gateway won't start with that key in the file, so it has to come out.
2. `autoModeRules` (Auto mode rules) or the Beta key `sshHostSandboxUnavailable` had been placed in a policy's `desktop:` block on a gateway older than 2.1.295. That block was the right place and those were the right names, but earlier gateways would not start with either key. Later gateways started, warned that they couldn't check the key, and sent it on unchanged.

**The gateway sends no keep-alive pings and the wait is too short.** From this release, `inferenceStreamIdleTimeoutSec` also extended the wait for such a gateway. Raising it past 900 gained nothing on the Code tab.